Code written for classic project usage in the Claude Enterprise Analytics API can reuse its query parameters when reporting on the new projects experience, with a few adjustments. Read `distinct_session_count` where you previously read `distinct_conversation_count`. Expect the ID prefix `chan_` where classic projects have `claude_proj_`, and pass nothing but `chan_` IDs to the `project_id` filter. The endpoint with these differences is `/v1/organizations/analytics/projects`.